**Comparing the two report builders for a Claude app eval**

An eval built with `/claude-api build-eval` presents its results in `report.html`, a file generated from the contents of `.claude/hillclimb/<flow>/`, where `<flow>` is the name of the flow being measured. Two builders can produce that file.

| | Lite builder | Full viewer |
|---|---|---|
| Files | `build-report-lite.mjs` | `build-report.mjs` and `lib/` |
| Size | 15 KB | about 1 MB |
| Bundling into a committed eval | copy the one file, which has no dependencies | possible only when it is on disk |

The lite builder, at `shared/evals/report/build-report-lite.mjs`, is part of the claude-api skill. A repository therefore lacks it unless someone puts it there, and that leaves a team with two ways to work.

The first is to rely on the skill. Someone who checks out an eval with no builder runs any `/claude-api` command, which extracts the lite builder along with the skill's guides, and then calls it with `node`:

```bash
R="<base directory>/shared/evals/report"   # the "Base directory for this skill" shown when the skill loaded
B="$R/build-report.mjs"; [ -f "$B" ] || B="$R/build-report-lite.mjs"
node "$B" .claude/hillclimb/<flow>/
```

The second line prefers the full viewer and falls back to the lite builder if `build-report.mjs` is absent.

The second way is to make the eval fully self-contained by copying the lite builder into the committed eval directory. A team that wants the full viewer in the repo copies `build-report.mjs` together with `lib/`, provided those files are present on disk.